An administrator filling in the Claude Code settings `extraKnownMarketplaces`, `strictKnownMarketplaces`, or `blockedMarketplaces` writes `source` values by hand, while a user who runs `claude plugin marketplace add` has Claude Code construct the object instead. That object, whether handwritten or generated, is called a marketplace source, and its job is to locate the marketplace file that defines a plugin marketplace.